If a model mapping in Claude Code seems to have no effect, check how its key is spelled. Unknown keys are ignored, and a key counts only when it is an Anthropic model ID as listed in the Models overview. For a dated model ID, the date suffix is part of the required spelling and must match that listing exactly. Provider strings such as Amazon Bedrock ARNs belong on the value side. These are the key rules for the `modelOverrides` setting.